GitHub's MCP server is reachable at `https://api.githubcopilot.com/mcp/`. To make that address known to an agent in Claude Managed Agents (beta), a Java program pairs it with a short name such as `github` and hands the pair to the agent builder at creation time. No token is included, since auth for the server goes in a vault. The Anthropic Java SDK class that wraps the pair is `BetaManagedAgentsUrlMcpServerParams`, and the builder method that receives it is `addMcpServer`.

```java
AgentCreateParams.builder()
    .name("GitHub Assistant")
    .model(BetaManagedAgentsModel.of("claude-opus-5-6"))
    .addMcpServer(BetaManagedAgentsUrlMcpServerParams.builder()
        .name("github")
        .url("https://api.githubcopilot.com/mcp/")
        .build())
```